**The first three steps of a vendor agreement review**

The vendor-agreement-review skill belongs to Anthropic's commercial-legal plugin, published in the GitHub repository anthropics/claude-for-legal. It measures an inbound contract against the team's playbook, the file of negotiating positions kept at `~/.claude/plugins/config/claude-for-legal/commercial-legal/CLAUDE.md`. Its workflow begins with Orient, continues with a Deal-breaker check, and then moves to a Term-by-term comparison.

*Step 1, Orient.* Claude is instructed to read the entire agreement once, quickly, and fill in a short table. The table records the kind of agreement (a master services agreement or MSA, SaaS subscription, professional services, license or other) and whether the company is customer or vendor. The plugin assumes customer and flags the exception. It also captures the counterparty, noting whether it is a BigCo that won't negotiate or a startup that will, along with the annual or total value if stated, the term and renewal mechanics, the status of the data processing agreement (attached, referenced by URL or missing), and whether the order form is separate or integrated.

*Step 2, Deal-breaker check.* The playbook names "one thing" the team treats as a hard no, and Claude looks for it first. Finding it produces a "⛔ DEAL-BREAKER PRESENT" block that cites the contract section and recommends pushing back with specific alternative language, or walking if the counterparty won't move. The block describes the detailed review as moot unless that term is resolved.

*Step 3, Term-by-term comparison.* Each playbook category is matched to its contract section. Every deviation gets the quoted playbook position, the exact contract wording, a gap type, ratings for legal risk and business friction, a plain-English reason it matters in one or two sentences, a paste-ready redline, and either the playbook fallback or "escalate to [person]" when no fallback exists.